Aisha has a batch of simple text edits and wants Claude Code to skip the reasoning it produces before answering. That reasoning is called extended thinking, and three controls switch it:

* **Current session:** `Option+T` on macOS, or `Alt+T` on Windows and Linux, toggles it.
* **Global default:** running `/config` and toggling thinking mode saves the choice as `alwaysThinkingEnabled` in `~/.claude/settings.json`.
* **Environment variable:** `MAX_THINKING_TOKENS=0` disables it.

The model decides whether any of this works. Thinking can't be turned off on Opus 5.5 and later, Sonnet 5.5 and later, Haiku 5.5, or the Fable models, where the toggle shows `Thinking can't be turned off`. Lowering the effort level reduces thinking there.

Aisha uses the Anthropic API, so she selects `claude-sonnet-5` by its ID and presses `Option+T`. On providers such as Amazon Bedrock, adaptive reasoning models may still think with thinking off.